**`--system-prompt-snapshot off` in Claude Code**

`--system-prompt-snapshot off` tells Claude Code to render the system prompt fresh on every request, rather than reuse the prompt recorded for the conversation. Version 2.1.267 (September 9, 2026) added it for iterating on prompt text.

```bash
claude --system-prompt-snapshot off
```

That release also improved prompt-cache stability in the opposite direction: subagents, and sessions started with `--system-prompt` or `--append-system-prompt`, began recording the system prompt and tool definitions once instead of re-rendering them.